# When an MCP server's tools change

Remote Model Context Protocol servers can add, rename or remove tools at any time. Three parts of the `mcp_toolset`, the `tools` entry of the Claude Messages API's MCP connector (beta), bear on what follows.

**Names that no longer exist.** A key in `configs` does not have to match a tool on the server. The API accepts unknown tool names precisely because servers change, so a retired tool does not make the request fail validation. A misspelled name passes for the same reason.

**Allowlist or denylist.** An allowlist turns tools off by default and names the wanted ones:

```json
{
  "type": "mcp_toolset",
  "mcp_server_name": "google-calendar-mcp",
  "default_config": { "enabled": false },
  "configs": {
    "search_events": { "enabled": true },
    "create_event": { "enabled": true }
  }
}
```

A denylist omits that default and names the unwanted tools, for example `"configs": {"delete_all_events": {"enabled": false}, "share_calendar_publicly": {"enabled": false}}`. Denylisting write or destructive tools is the recommended step for a read-only assistant, or where a human should confirm state changes.

| Pattern | Named tools | Any tool not named |
| --- | --- | --- |
| Allowlist | Enabled | Disabled by `default_config` |
| Denylist | Disabled | Enabled by the system default |

**A pinned list.** The toolset's optional `tools` array holds a pinned copy of the server's tool list, so a change on the server does not alter what Claude receives in mid-conversation. If an unpinned list changes, the next request can fail the prefix check on thinking blocks and get a 400 error. Pinning is available with the `mcp-client-2026-09-15` or `mcp-client-2026-11-21` beta header and not with `mcp-client-2025-11-20`.